A subtitle-translation studio has generated a private key so that its agents can send signed tokens to an MCP server. The key sits on the host, and the engineer staring at `docker-compose.yml` needs the server container to get it.

In a Docker Compose stack of self-hosted Claude Managed Agents, the agent identity key reaches the `cma-server` service through a prepared edit. She finds this line in that service and deletes it:

```yaml
volumes: *server_mounts
```

Then she uncomments the `volumes:` block directly below it.

The edit has a side effect: `cma-server` no longer reads the `x-server-mounts` list. If the studio ever changed that list, she makes the same change in the block she just uncommented. When the rest of the setup is finished, she applies it with `docker compose up -d` from the Compose file's directory instead of a restart.